Meal plans from a marathon training app sometimes end in mid-sentence, mostly for runners with many constraints. Each cut-off Claude API response has a `stop_reason` of `max_tokens`. The developer is puzzled, because the visible text is well under the cap. The limit covers more than the text: this stop reason means that thinking (Claude's reasoning before the answer) and text together reached `max_tokens`. A limit that fits an answer alone is often too small once Claude thinks about a hard request. The right fix depends on the request. A week of meals balanced against training load needed the reasoning, so the developer raises `max_tokens` for it. A simple snack suggestion didn't, so lowering the effort setting is the better move there.